# Briefing: quality checkpoints in QuickDesign's UGC video pipeline

**Subject.** The QuickDesign skill, shipped in the quickdesign plugin of anthropics/claude-plugins-community, directs Claude through making talking-avatar videos out of Seedance 2.0 segments. Two checkpoints catch mistakes before later renders depend on them.

**Checkpoint one: the edited face.** Some segments start from a reference image that nano-banana-2 has edited. Claude performs this check itself. Before it submits such a segment, it confirms that the edit kept the person's identity, and a drifted face means the edit is generated again.

**Checkpoint two: Segment 1.** This one belongs to the user, and the skill labels it a hard stop. Voice continuity works by feeding Segment 1's audio into every segment that follows. A wrong voice, the wrong avatar, a mispronounced word or off-brand framing in Segment 1 therefore wastes spend N times over, where N is the number of segments.

**Who is affected.** Multi-segment plans always pass through the gate, and single-segment plans do not. Auto mode does not shorten it, because the spend multiplier is the same however patient the user is.

**What Claude does at the gate.** It shares Segment 1's video URL in the chat, taken from the output of the `--wait -o <seg1.mp4>` step, and then calls the `AskUserQuestion` tool with three options:

1. "Looks right — render Segs 2..N", marked as recommended if Segment 1 is clean.
2. "Re-render Seg 1", which allows a tweak to the prompt, reference, duration or quoted speech.
3. "Cancel the multi-segment plan".

**What waits.** Audio extraction and the parallel rendering of Segments 2..N begin only after the user picks "Looks right".